Who belongs to a workspace is answered by GET /v1/organizations/workspaces/{workspace_id}/members, which produces `SyncPage[WorkspaceMember]`. A POST to the identical path puts a new member in the workspace and produces a single `WorkspaceMember`. Python code reaches both through the Anthropic Python SDK resource `client.organization.workspaces.members`, where the methods are `list` and `add` and each takes `workspace_id` as its first argument.

```python
# client is the SDK client; params holds keyword parameters
members = client.organization.workspaces.members
members.list(workspace_id)           # SyncPage[WorkspaceMember]
members.add(workspace_id, **params)  # WorkspaceMember
```